**Digging the words out of a stream event**

*First week with the Claude API in Go. `stream.Current()` gives me an event, but I only want the bits of text. How do I get at them?*

Unwrap the event in two steps, each a type switch. The outer switch on `event.AsAny().(type)` picks out `anthropic.ContentBlockDeltaEvent`, the event that carries a delta (an incremental piece of content). The inner switch on `eventVariant.Delta.AsAny().(type)` picks out `anthropic.TextDelta`, whose `Text` field is what you print:

```go
for stream.Next() {
    event := stream.Current()
    switch eventVariant := event.AsAny().(type) {
    case anthropic.ContentBlockDeltaEvent:
        switch deltaVariant := eventVariant.Delta.AsAny().(type) {
        case anthropic.TextDelta:
            fmt.Print(deltaVariant.Text)
        }
    }
}
if err := stream.Err(); err != nil {
    log.Fatal(err)
}
```

Here `stream` comes from the Go SDK's `client.Messages.NewStreaming`. Events of other types match no case and print nothing.